**Q: I set `CLAUDE_CODE_DISABLE_ATTACHMENTS=1` in my Agent SDK app to silence the task list reminders, and now `@` file mentions don't pull in file contents. Bug?**

That is expected. The variable turns off three system reminders (context messages Claude Code adds to the conversation): task list nudges, file-changed notes, and the skill list. It has one more effect, which is the one you hit: Claude Code sends `@` file mentions as plain text instead of expanding them into file content.

It doesn't silence everything, either. The list of available subagents still arrives, and so do background task notifications. Check whether your agent relies on the skill list or on expanded mentions before you keep the variable set.